**`MCP_INSPECTOR_SECRET_STORE`**

`MCP_INSPECTOR_SECRET_STORE` picks the secret store, where the MCP Inspector keeps credentials such as OAuth tokens. Every client reads it: web, CLI, TUI and `mcpdo`, the experimental connection client. It takes `keyring`, `file` or `memory`, case-insensitive, and a valid value selects that store outright and skips the keychain probe. An empty value counts as unset, and any other value is ignored with a warning.

```bash
MCP_INSPECTOR_SECRET_STORE=file mcp-inspector --web
```